**When a Snowflake table "doesn't exist"**

A missing-table problem in a query sent through the Snowflake SQL API v2 should be investigated by looking at quoting first, according to the snowflake-api skill in Anthropic's claude-tag-plugins repository. Written in quotes and lowercase, `"my_table"` names an object separate from `my_table` or `MY_TABLE`. The mismatch comes from Snowflake's case-sensitivity rule, under which identifiers written without quotes are uppercased.